# Exercise: Reading Three Managed Agents Event Logs

Each excerpt below comes from a Claude Managed Agents session created with a budget, which pauses work when consumed list cost reaches the cap. Decide what happened before reading the answer.

**Log A.** The last event is `session.status_idle` with `stop_reason: budget_reached`. *Where is the cost of the work so far?*

Look one event back. For a budget pause, `session.usage` always sits directly before this idle event, and it is a snapshot of the session's cumulative usage and tracked list cost.

**Log B.** One thread shows `session.thread_status_idle` with `budget_reached`, but the session is idle with `stop_reason: requires_action`. *Is the session's stop reason wrong?*

It is correct. A second thread is waiting on a tool ask, meaning a call that needs a `user.tool_confirmation` or a tool result from the client. When one thread waits on an ask and another is paused at the cap, the session reports `requires_action`. Send the confirmation or result as usual. Settling the ask causes no model request.

**Log C.** An operator says she sent `user.interrupt` twice, once while the agent was running and once after the whole session had paused at its budget. A search by event ID finds neither. *Were both lost?*

The first is in the event list, but interrupt events may have empty IDs in the current implementation. Locate it by matching `processed_at` to the time she sent it and by checking the IDs of the neighboring events. The second cannot be found by any method. With all threads paused at the cap, the platform accepted that interrupt, ignored it and never persisted it.